**How to build a joiners-and-leavers timeline with the Claude Compliance API**

1. **Request the right activity types.** Call the activity feed with an `activity_types[]` filter. Invites have five types, ending in `sent`, `re_sent`, `accepted`, `rejected` and `deleted`. Add the types that describe departures.

```
GET /v1/compliance/activities
  ?activity_types[]=org_user_invite_sent
  &activity_types[]=org_user_invite_re_sent
  &activity_types[]=org_user_invite_accepted
  &activity_types[]=org_user_invite_rejected
  &activity_types[]=org_user_invite_deleted
  &activity_types[]=org_user_left
  &activity_types[]=org_user_deleted
  &activity_types[]=org_user_shares_retained
```

2. **Page to the end.** A page can hold fewer than `limit` activities while `has_more` is `true`, so stop only when `has_more` is `false`.

3. **Fill in the offer.** From each `org_user_invite_sent` activity, take the recipient's address from `invited_email`, the role granted on joining from `invited_role`, the value of `invited_seat_tier`, and the RBAC groups the user will be added to from `invited_rbac_group_ids`. Every one of these fields is optional, so allow for blanks.

4. **Separate the two kinds of exit.** `org_user_left` means the user removed themselves from the organization, and `previous_role`, when present, shows the role held beforehand, for example "user" or "admin". A user who was removed appears as `org_user_deleted`.

5. **Attach what stayed shared.** `org_user_shares_retained` applies to either kind of exit. It is recorded when projects, skills, plugins or chats the member had shared were still shared and those shares were kept. Its `user_id` is the tagged ID of the member who left or was removed.